Start from where the encrypted record of prompts, responses, and model reasoning, known as Sealed Safety Data, ends up. If it isn't retained at all, monitoring isn't automated, and model and capability access is limited, the arrangement is Legacy ZDR (Zero Data Retention). The other two arrangements offer Claude's most capable models and automated safety monitoring that Anthropic runs. Anthropic-managed storage marks the default, called Anthropic managed. A bucket in the customer's cloud account marks Enterprise Frontier Safeguards (EFS), a beta offering that is also ZDR.